It is the middle of the month, and Rafael, a freelancer who buys search ads for six clients, worries that one of them will burn through its money early while another leaves funds unspent. He wants to spot both problems before the month ends.

The Windsor.ai for Search Ads plugin for Claude includes a slash command for this check:

```
/pacing
```

Pacing means how quickly spending is moving relative to a budget. The command shows month-to-date ad spend against budget for every connected account, client or brand. It also identifies the ones projected to over-spend or under-spend. For Rafael that supplies two things at once: where each client stands so far this month, and which clients are heading above or below their budgets. The accounts must be connected through Windsor.ai to be part of the view.